# Postmortem: The Premium Lane That Slowed Down

**Summary.** An application routed urgent Claude API traffic to `claude-opus-4-6` with `speed: "fast"`, the setting that requests fast mode. In early July 2026, its operators noticed slower responses but no failed requests.

**First hypothesis: throttling.** The operators suspected a rate limit change, because Anthropic had reorganized usage tiers on June 26, 2026 into Start, Build and Scale. That change raised limits, brought Claude Sonnet and Claude Haiku up to Claude Opus limits at every tier, and left no organization with lower limits. The page at platform.claude.com/settings/limits in the Claude Console showed the organization's tier and current limits, and the hypothesis was dropped.

**Cause.** Fast mode had been removed for Claude Opus 4.6 on June 29, 2026. Requests that still asked for it succeeded, ran at standard speed and were billed at standard rates instead of premium pricing. The application never read `usage.speed`, the response field that reported the speed actually used.

**Why alerts stayed quiet.** The alerts counted errors only. They had worked two weeks earlier, when Claude Opus 4 (`claude-opus-4-20250514`) was retired on June 15, 2026 and every Claude API request from a forgotten batch script began failing.

**Rejected fix.** Switching to `claude-opus-4-7` would have bought only weeks. Its fast mode was deprecated on June 25, 2026, with removal set for July 24, 2026, after which `speed: "fast"` requests to it were to return an error.

**Actions.**
1. The urgent route moved to Claude Opus 4.8, the recommended destination for fast mode users of both Claude Opus 4.6 and Claude Opus 4.7.
2. The batch script also moved to Claude Opus 4.8, the recommended replacement for Claude Opus 4.
3. Monitoring began recording `usage.speed`.